**We configured the sandbox centrally for Claude Desktop Code sessions on Claude for Government, so developers can't weaken it on their own machines, right?**

They can. The operating-system-level sandbox on macOS and Linux limits Claude; it does not limit a user who chooses to loosen it. Users have two ways to do so through their own Claude Code settings. One is to widen which files sandboxed commands are able to read or change. The other is to exempt specific commands in a Claude Code settings file. An exempted command leaves the sandbox entirely and runs under whichever permission mode the user selected for that session.